A front-end engineer named Tomasz is reviewing a checkout screen that a colleague made with Claude. Before he estimates the work, he wants to know whether the "Pay now" button is the team's real button or something that merely resembles it. He has been comparing screenshots by eye.

Claude shows this directly when the design was made with a design system, the reusable record of a company's colors, type and components. Tomasz selects the button in the design. Where Claude used a component from the design system, the outline of the selected part is a different color, and the Layers list displays the component's name. Real components are available to designs and prototypes only if the design system includes them. Design systems are in beta, on the Pro, Max, Ultra, Team and Enterprise plans, and aren't part of the Free plan.